**Tracing a config back to its AWS key and role**

Leila manages an AWS account for a travel booking company and sees several KMS keys with unhelpful names. She needs to learn which key and which IAM role a given Anthropic encryption config points to.

She can fetch the config with the Claude API's Get External Key endpoint, `GET /v1/organizations/external_keys/{external_key_id}`, and read `provider_config` in the returned `ExternalKey` object, a CMEK external key config. An example for an AWS key looks like this:

```json
"provider_config": {
  "kms_arn": "arn:aws:kms:us-east-1:111122223333:key/abcd1234-5678-90ab-cdef-000011112222",
  "type": "aws",
  "region": "us-east-1",
  "role_arn": "arn:aws:iam::111122223333:role/anthropic-cmek"
}
```

Leila matches `kms_arn` against her keys, `role_arn` against her roles, and `region` against the region where she is looking, while `"type": "aws"` marks the provider. These provider fields become effectively immutable once any workspace references the config.